`--remote-control-session-name-prefix` overrides the default prefix of Remote Control session names in Claude Code. Version 2.1.92 (April 4, 2026) made that default the machine's hostname, so a computer called `myhost` produces a session name such as `myhost-graceful-unicorn`. The flag is the way to use a prefix other than the hostname.